A grant writer wants Claude to draw only on past proposals stored in OneDrive, and she keeps typing "don't look at my email" at the start of each request. She doesn't want to disconnect, because she needs the documents. Claude's Microsoft 365 connector lets her control this with a setting. The connector is made of individual tools, and each can be switched on or off selectively, so document search can stay on while email access is turned off. The steps are short:

1. Click on "Microsoft 365."
2. Under Tool permissions, toggle the tool on or off.

She turns off the email tools and leaves document search running. If she later wants help with correspondence, she toggles them back on in the same place.